A newer drawing revision may tighten a tolerance and thereby add an operation, so an operation list (a routing) written for revision 1 cannot be assumed to fit revision 2. Stripping the revision suffix would make the two appear to match, which is the error to avoid. Anthropic's Claude for Manufacturing plugin therefore has its `data-consolidate` skill apply no automatic fix. It states the routing's revision, the quoted or current revision and, where available, the changes in the drawing's revision history, reporting the case as a routing revision mismatch.